The `GIT_SSH_COMMAND` that Anthropic Sandbox Runtime (srt) injects is a client that authenticates to the proxy. Any such authenticating client, on any port, receives a reason configured in `network.deniedDomainReasons` as the status phrase of the `403` that answers its CONNECT, which that command and many HTTP clients print. In this position the reason is cleaned and cut the same way as in the violation line. Every non-ASCII character turns into `?`, since clients disagree on how to read one in a status line.